Marta maintains a logistics backend and spends most of her day in a shell. When a refactor touches many files, she copies snippets into a browser chat, pastes the answers back into her editor, and loses track of what changed. She would like to hand over bigger jobs from the terminal she already has open, without giving up sight of the work.

Claude Code fits this need. It is a command line tool that gives access to Claude models directly in the terminal. A developer can delegate complex coding tasks to it while keeping transparency and control over what happens. Once Claude Code is installed, Marta starts a session by typing one command in her terminal window:

```
claude
```

She can then delegate the refactor from the terminal instead of moving code between windows.